**Q: If someone switches off extra usage for our organization, I believe the org spend limit's amount is kept rather than wiped. Is that so, and can Terraform show me the state?**

That is right. The `anthropic_beta_spend_limit` resource in the Anthropic Terraform provider has a read-only Boolean, `is_enabled`, for this. On an `organization` limit it reads `false` while extra usage is switched off for the organization. The `amount` is kept during that time and applies again once extra usage is switched back on. For other limits, meaning `user` and `workspace` scopes, `is_enabled` is always `true`. Since the attribute is read-only, it reports the state and cannot be set in your configuration.